`srun --pty bash -l` starts a job on a cluster, and it is the workaround for connecting that cluster to Claude Science (beta) when programs aren't allowed to keep running on the login node:

```
srun --pty bash -l
```

Run the **Add compute** command inside that job. The compute node needs internet access, and the connection ends when the job ends.